Two developers at a bicycle maker disagreed about the last branch of their service that approves staff requests to Claude: what happens when a kind of request arrives that nobody coded for? One wanted to return a 400 and an alert.

The service is an AI security server for Inference hooks, a Claude Enterprise feature in which Anthropic sends each governed request as a frame and waits for a verdict. For a top-level `type` that the server doesn't recognize, the right reply is HTTP 200 with:

```json
{"action": "allow"}
```

An unknown field can be skipped, but a new event type can't, because the request is still waiting for a verdict. A 400 isn't a verdict. Anthropic counts it as a webhook failure, and sustained failures trip the circuit breaker, which stops enforcement. One consequence: this branch allows every file until the server has file frame rules.